Patent drafters work with an assistant built on Claude Fable 5.2 through the Claude API. It already summarizes the start of each drafting session and resends the closing exchanges word for word, using keep-tail compaction, the Messages API beta turned on with `compact-2026-09-04`. Now the developer must deploy it on other clouds.

Claude Fable 5.2 is not listed for the feature on plain Amazon Bedrock or on Microsoft Foundry (hosted on Azure). For plain Amazon Bedrock, Claude Fable 5.1 or Claude Fable 5 can take its place, as both are listed on every supporting platform except Microsoft Foundry (hosted on Azure). That Azure hosting lists no Fable model for keep-tail compaction. Amazon Bedrock (bedrock-runtime), Claude Platform on AWS, Google Cloud (Google managed) and Microsoft Foundry (hosted on Anthropic) list all three Fable versions.